AdWhispr Ads, a plugin in the Claude marketplace, offers several ways to look up advertising data. Its semantic search finds ads by concept, with "social proof" and "founder story" given as examples. It pulls a brand's TikTok ads and puts the proven winners first. The plugin also gets real Google Keyword Planner data for any topic.